**Checking whether a Claude Code mod's variable write went through**

A mod can learn the outcome of setting or unsetting a variable from the value that the call resolves with. An empty object, `{}`, means the change is done. An object of the form `{ deny }` means the write did not happen and carries the reason. Claude Code 2.1.301 (October 15, 2026) gave these results to `$.env.set`.